**Q: I'm writing up latency options for my manager. Higher effort and a bigger Claude model are both on the list. How should I present them next to our spending cap?**

Label both as latency levers that cost money. On the Claude API, effort sets how many tokens the model spends, so raising it is a paid change, and moving to a larger model is a paid change too. They deserve testing, since effort usually changes the call count in an agent loop and a more capable model sometimes finishes in fewer turns.

For each option, work out what it adds per task and count that amount against the application's cost limit. Show that figure beside the seconds per completed task that you measured on your eval.